Two secrets sit side by side in a coffee roaster's deployment notes. The developer who wired Claude to the roast-batch tracker last week figured both might come in handy, so both are still live.

They are the two kinds of token that an MCP tunnel in Claude Enterprise uses, the tunnel being the link from Anthropic to tool servers in the roaster's network. The connect token authenticates the tunnel client's outbound connection. The other is the setup token, and it should be revoked once setup is done, whether the install runs on Helm or on Docker Compose.

The danger lies in the pair. An attacker with a connect token and a setup token can add their own certificate authority (CA) to the tunnel, run a proxy that Anthropic trusts, and read the requests, OAuth tokens included.